**When does an MCP Inspector load test end?**

If I set `--load-duration 30`, are the outstanding calls killed at the 30-second mark? And what happens if I also give a request count?

Nothing is killed. `--load-duration <sec>` only stops the MCP Inspector from starting new calls after that many seconds, and calls that are already in flight still finish. Its default is `10` when `--load-requests` is not set. `--load-requests <n>` is the count-based limit: the run stops after starting that many calls. You can pass both flags together, in which case the limit that is reached first ends the run.